**Research credits and the browser chat**

A lab manager named Priit Saar learns that his marine biology group has been awarded free credits by Anthropic. Most of the team chats with Claude in a browser to discuss results, and he tells them their usage is now paid for.

That announcement needs a correction. Credits from Anthropic's AI for Science Program are for API use, and they do not apply to the Claude web app. They cover the standard Claude model suite; non-standard and non-public models are outside the program.

To benefit from the award, the group has to send its work to Claude through the API, for example from the scripts that process its survey data, using the account that received the credits. Conversations that team members hold in the Claude web app are not covered by the AI for Science credits.